An IT administrator at an insurance firm distributes internal skills two ways: some are shared across the organization, others ship inside plugins from the company's own marketplace. He has been keeping a spreadsheet that maps ids to names by hand so his adoption report is readable.

The Claude Enterprise Get Skill Usage endpoint (`/v1/organizations/analytics/skills`, `read:analytics` scope) already does most of that mapping. Its `skill_display_name` field resolves for organization-shared skills and for skills delivered by the organization's own plugins, meaning its plugin marketplaces and its library. Plugin skill names appear without their `plugin:` prefix. The literal `unknown` bucket row gets the fixed label "Unknown skill".

The field can still be null in some cases, such as a since-deleted skill or an organization without display-name resolution enabled, so his report needs `skill_name` as a fallback.